**Q: I assumed that if an AI use case isn't in our registry, the ai-governance-legal triage skill just rejects it. Is that what happens?**

No. An unregistered use case is not rejected by default. In Anthropic's claude-for-legal repository, the use-case-triage skill tells Claude to default to CONDITIONAL pending an AI impact assessment (AIA) when the registry has no match. Claude should also give a preliminary read on risk and route the use case to that assessment. The scripted message reads:

> "This use case isn't in your registry yet. Defaulting to CONDITIONAL pending an AI impact assessment. Here's my preliminary read on risk: [preliminary read]. Next step: run the impact assessment, and I'll add the use case to the registry once classification is settled."

The registry entry comes after the classification is settled.